Hugging Face Skills has a list of key features on its page in the Claude plugin marketplace. The features named there include automatic model saving to the Hugging Face Hub, real-time training monitoring, GGUF conversion for local deployment, cost estimation tools, and multi-GPU support. They accompany the plugin's 8 specialized skills, among which are model training, model evaluation, and compute job execution.